`tres-asset-balance-validation` is the skill in the TRES Finance plugin for Claude Code that compares TRES wallet balances with DeBank and writes, among its outputs, an interactive HTML report with collapsible wallet cards. Cards for wallets that contain DeFi positions should start expanded, using this HTML element:

```html
<details open>
```

The reason given is that the positions are then immediately visible.